A long Claude Code session can cross a price step well before it fills the model's window. Prompts above 100K tokens are billed at a higher per-token rate on Haiku 5.5, even though the model can hold ten times that amount. On the Anthropic API, no particular plan is needed to get the 1M token context window with Haiku 5.5, because all plans have it.